A security consultant named Aiko prepares a Monday briefing for each client she advises. She needs the client's basic details, the issues on record and the leading weaknesses, all held in the Conviso Platform, and she wants to know whether a connected assistant has tools for them.

The Conviso MCP Server does. This Claude marketplace plugin exposes the Conviso Platform to MCP clients, which are applications that call an MCP server's tools. Its listed tools for companies, issues and vulnerabilities include:

```
get_companies
get_company_info
get_issue
get_issues
get_top_vulnerabilities
```

Each part of her briefing lines up with a name. `get_companies` and `get_company_info` concern companies, `get_issue` and `get_issues` concern issues in singular and plural form, and `get_top_vulnerabilities` concerns the top vulnerabilities. Aiko adds the plugin through "Add to Claude" on its listing.